**A day-long session that wouldn't share**

Priyanka spent a whole day refactoring a billing service with Claude Code. When a survey prompt asked whether she would share her session transcript, she agreed and got this back:

```text
Couldn't share the transcript.
```

She suspects the session was simply too big, and size is one possible cause. The upload must fit an 8 MiB limit, so on a long session Claude Code progressively drops parts of the share to make it fit. The message appears when no reduced version can be sent. It also appears when a network or server error stops the upload.

The meaning shifts on third-party providers, on Claude apps gateway sessions, and when no Anthropic credentials are available. Claude Code saves a local archive there instead of uploading, and the message means it couldn't write that archive.